**What is Light, the one that shows up in the Claude marketplace?**

Light is a finance platform. Its listing in the Claude marketplace describes it as "the finance platform for your company's spend, bills, cards, and accounting." Light appears in the marketplace because it offers a connector, an integration that lets Claude work with a user's Light data. The listing's tagline is "Work with your Light finance data in Claude." The four areas named in that description line up with much of what the connector covers once it is connected: bills and vendors, cards and card transactions, expenses and reimbursements, and accounting data such as the chart of accounts and tax codes.